**`<example>`, `<user>`, `<response>` and `<rationale>` tags**

The `<example>` block that teaches Claude Fable 5.1 to quote retrieved material properly goes in the system prompt and holds three tags. The response uses reworded indirect speech and marks only one short phrase as a quotation. Replace `web_search` with your own tool's name, so the model reads that line as templated tool output and not as literal text to emit.

```text
<example>
<user>compare how two outlets covered the bridge closure</user>
<response>
[web_search: Harbor Bridge closure]
One outlet stresses local business. The other blames funding and calls the closure "entirely foreseeable."
</response>
<rationale>CORRECT: One short marked phrase; every other claim is reworded.</rationale>
</example>
```